**Q: Can I try the security scanner on my own code after Anthropic's "Cyber at the Frontier, Level 1" workshop, and is that free too?**

Attendees receive a link to point the Claude Security plugin at one repository of their own, but this step has two requirements: Claude Code and paid access. The workshop itself is free, and its walkthrough of the plugin happens in a guided browser simulation. The move from that simulation to your own code is where the two requirements apply. Anthropic describes the link as covering one repo.